**Users see our sign-in screen or "Restart required" after we left the console**

*Odd one. We moved Claude Desktop off the Enterprise Admin Console and removed people from that organization. Now some of them get the organization's sign-in screen, and others get a Restart required prompt. Why?*

Check whether the managed profile still has a key that restricts the deployment mode, or `forceLoginOrgUUID` for standard Claude Desktop. On Claude Desktop 2.37337.0 or later, a device without that key normally goes back to the console's configuration at its next launch. When the user's sign-in to the organization has expired or you removed the user, the app shows the organization's sign-in screen or a **Restart required** prompt instead. Put the key back in the profile; a key added later takes effect at the device's next launch.